**Q: I treat summaries like a log: each new one gets appended after the previous. Does Claude's compaction work that way?**

It works by replacement. To compact a second time with on-demand compaction on the Claude API (beta `compact-2026-09-04`), send the `compaction` field on a request whose `messages` start with the current `compaction` block:

```json
"compaction": {"type": "summarize"}
```

When the new block comes back, it takes over. From then on, send only that newest block at the front of the history and discard the older one. A request that carries more than one `compaction` block is rejected with a 400, so an append-style log of blocks fails on the first request that holds two.